**My cache warm-up call writes tokens, but my first real request still misses. Why?**

*I send a `max_tokens: 0` request to the Claude API at boot with the same system prompt as production. Usage shows a cache write, yet the first user request doesn't read it. The prompt text is identical!*

Compare the thinking and effort settings of the two requests. The Claude API renders both into the prompt, and prompt caching is a prefix match on the exact bytes of the rendered prompt. If your pre-warm (the `max_tokens: 0` request that writes the cache ahead of traffic) uses a different `thinking` value or a different `effort` than production, it can write an entry that your real requests never hit, even when the system text matches.